**Picking a model for a new agent. Which model IDs work with Managed Agents? Is Haiku an option?**

Haiku is an option. Claude Managed Agents (beta) supports these models:

- **Fable:** `claude-fable-5-2`, `claude-fable-5-1`, `claude-fable-5`
- **Mythos:** `claude-mythos-5-2`, `claude-mythos-5-1`, `claude-mythos-5`, `claude-mythos-preview`
- **Opus:** `claude-opus-5-6`, `claude-opus-5-5`, `claude-opus-5`, `claude-opus-4-8`, `claude-opus-4-7`, `claude-opus-4-6`, `claude-opus-4-5-20251101`
- **Sonnet:** `claude-sonnet-5-6`, `claude-sonnet-5-5`, `claude-sonnet-5`, `claude-sonnet-4-6`
- **Haiku:** `claude-haiku-5-5`, `claude-haiku-4-5-20251001`

Two of the IDs end in a date, `claude-opus-4-5-20251101` and `claude-haiku-4-5-20251001`, while the others do not. To confirm later which model a thread ran on, select the thread in the Threads tab of the Claude Console session viewer's Inspector, which Developers and Admins can open.